An ecommerce owner assumes that making it easy to cancel an order will cost him sales. He is tempted to add friction, and he asks whether any store has seen the opposite effect.

Fellow did, according to Anthropic's case study on Kodif, a customer support automation platform that uses Claude in Amazon Bedrock. When Fellow implemented Kodif's AI-powered cancellation flow, it found that the streamlined process led to increased revenue.

The reason lay in what customers did after they began. Those who initiated a cancellation often realized that they had forgotten to add items to their order. Because modifying the order was easy, they were encouraged to add more products instead of canceling, and overall order values rose. This is one client's finding, and the case study gives no figure for the size of Fellow's increase.